The request setting `speed: "fast"` asks for fast mode, and Claude Opus 5.6 answers it with an error wherever fast mode isn't available for the request. Code that migrates from Claude Opus 5.5, Claude Opus 5 or Claude Opus 4.6 is affected. Claude Opus 5.6 has fast mode on Claude Models on Google Cloud (Anthropic managed) and on Claude Models on Google Cloud (Google managed). Check where fast mode is available before changing the model ID.